**A warning in place of a failed gateway start**

Admins who see the gateway start with a warning, in a case where it once didn't start at all, may be looking at a change from Claude Code 2.1.341 (December 9, 2026). The case that it covered is specific: Claude Desktop has removed a setting, and that setting is still present among the gateway's `desktop` settings.